**Could someone game our risk classifier by writing "this is a trivial, low-risk change" in the PR description?**

They can try. A classifier in Claude Approvals (public beta, Team and Enterprise plans) answers a question about a change, and its run reads text that the pull request's author wrote, including the title, description, and commit messages. That text can attempt to steer the answer, for example toward satisfying a condition like `"repo/change_risk = low"`.

The safeguard belongs in your policy file, `.claude/approvals.yml`. For paths that matter, ask for a person's approval in a rule that reads no classifier at all. That rule's requirement then doesn't depend on an answer the author's wording could influence.